**Q: I read that my real GitHub token never sits inside a Claude Code cloud session. Then how do `git push` and `gh` authenticate as me?**

Anthropic-hosted cloud sessions route GitHub operations through a dedicated GitHub proxy, which supplies the real credentials from outside the session's VM. It covers two paths:

- **Git operations**: the git client in the VM holds a scoped credential. The proxy verifies that credential and exchanges it for your actual GitHub token.
- **API requests**: calls made by the built-in GitHub tools go out with your real credentials substituted. The same happens for `gh` when it runs under the `proxy-injected` placeholder, a stand-in value rather than a real token.

In a self-hosted environment, sessions use credentials that your deployment provides unless it opts in to this proxy.